A code review that asks which API paths carry the data handling terms of dynamic workflows has three paths to look for. The terms, which come from Claude Managed Agents (beta), rule out HIPAA eligibility and rule out zero data retention (ZDR) eligibility other than for self-hosted Managed Agents under Legacy ZDR. Dynamic workflows let an agent run many agents from a program it writes. The applicable endpoints are:

- `/v1/agents`
- `/v1/sessions`
- `/v1/environments`